**Q: Two things I'm chasing in our Java service: a `content_too_large` error from web fetch that our code has no case for, and streaming overhead. Has the SDK addressed either?**

Anthropic Java SDK 2.62.0 (2026-09-10) touched both. It added `content_too_large` as an error code for the `web_fetch` tool, so that is the first version of the SDK to include the code.

For streaming, the release made two performance improvements. It began appending tool input JSON in place, and it began buffering text deltas (the incremental pieces of streamed text) instead of rebuilding blocks for every delta. If your service runs a version earlier than 2.62.0, moving to that version or a later one gives you the error code and both streaming changes.